**Editor's notes: correcting option names in an internal tracing wiki**

A teammate drafted a wiki entry on OpenTelemetry for our TypeScript and C# services that use the Anthropic SDK. The draft copied Python names throughout, and these notes fix it.

**Draft:** "Set `open_telemetry` and `traces.content_mode` in TypeScript."
**Correction:** TypeScript uses camelCase, as do Java and PHP: `openTelemetry`, `traces.contentMode`, `traces.maxContentBytes`, `conversationId` and `tracerProvider`.

**Draft:** "C# uses the same names."
**Correction:** The C# names are `OpenTelemetry`, `Traces.ContentMode`, `Traces.MaxContentBytes` and `ConversationId`. To choose the tracer provider that receives the SDK's spans, C# uses `AddSource("com.anthropic.sdk.csharp*")`.

**Draft:** "Spans show the prompt and Claude's answer automatically."
**Correction:** They leave both out, because the default content mode is `metadata_only`. Set the content mode option to `content`, or set `ANTHROPIC_OPEN_TELEMETRY_TRACES_CONTENT_MODE=content`. The variable applies only when the client is not given the OpenTelemetry option in code.

**Draft:** "Disable `propagation` in both services, since our HTTP instrumentation sends trace context and baggage headers already."
**Correction:** This is sound for TypeScript, where the SDK stops sending those headers and keeps emitting spans. It cannot be applied to C#, the one SDK that lacks `propagation`.

**Draft:** "Disabling propagation and disabling spans are equivalent."
**Correction:** They are separate. Turning spans off for a client, done through `openTelemetry` in TypeScript and `OpenTelemetry` in C#, is meant for cases such as another library already tracing the SDK.